**Q: What makes `workflow-hardening.yml` fail in claude-agent-sdk-python, and does it have blind spots?**

In the anthropics/claude-agent-sdk-python repository, `.github/workflows/workflow-hardening.yml` fails in two kinds of cases.

The first concerns jobs that run the Claude Code action or mention `ANTHROPIC_FEDERATION_RULE_ID`. The check fails when such a job breaks the firewall-runner protection (`runs-on: ubuntu-24.04-firewall`) or the auto-permission-mode protection (`--permission-mode auto` in `claude_args`).

The second concerns the network allow list, `.github/egress-firewall.yaml`. The check fails when the list is missing, is empty, is not `mode: enforce`, or names a host with `*`.

It does have a blind spot: it cannot see a job that calls Claude another way. The repository's CLAUDE.md therefore says to check new workflows by hand too.